A team cutting the Claude cost of its code-review bot notices a habit: whatever the eval shows, the round's write-up explains it convincingly afterwards. No idea ever gets ruled out.

The fix in a Claude cost-reduction search is to make the optimizer, the agent proposing changes, predict before it measures. Each round's proposal must contain:

- a point estimate and an 80% interval for every cell (each configuration being tested), on both score and cost
- named falsifiers, of the form "if X happens, the lever is dead; say so"

For the code-review bot, a proposal to remove duplicate lookups could name an unchanged tool-call count as its falsifier. After the round, the team compares the outcomes to the intervals. Where results missed, the next round's intervals are shifted and widened to reflect the miss.